**Business hours and closure sets compared**

The Operating Hours tag of the Zoom Contact Center API covers two resources, business hours and closure sets. The endpoint inventory in the Zoom plugin for Claude, from Anthropic's knowledge-work-plugins repository, gives each of them seven operations in the same arrangement. Business hours live under `/contact_center/business_hours` and are identified by `{businessHourId}`. Closure sets live under `/contact_center/closures` and are identified by `{closureSetId}`.

| Action | Business hours operation ID | Closures operation ID |
|---|---|---|
| GET on the collection path (list) | `listBusinessHours` | `listClosures` |
| POST on the collection path (create) | `businessHourCreate` | `closuresSetCreate` |
| GET on the ID path | `getABusinessHour` | `getAClosureSet` |
| PATCH on the ID path (update) | `businessHourUpdate` | `closureSetUpdate` |
| DELETE on the ID path | `businessHourDelete` | `closureSetDelete` |
| GET on the ID path plus `/flows` | `listBusinessHourFlows` | `listClosureSetFlows` |
| GET on the ID path plus `/queues` | `listBusinessHourQueues` | `listClosureSetQueues` |

The ID paths are `/contact_center/business_hours/{businessHourId}` and `/contact_center/closures/{closureSetId}`. Both resources are updated with PATCH. Both also expose their flows and their queues through GET sub-paths, for example `/contact_center/business_hours/{businessHourId}/queues` and `/contact_center/closures/{closureSetId}/flows`.

The naming differs in small ways. The closures path says `closures`, while POST to it creates a "closure set". The create operation is spelled `closuresSetCreate`, with a plural "closures", whereas update and delete are `closureSetUpdate` and `closureSetDelete`.